Looping over employees one at a time will never produce a complete export of cloud sessions from the Claude Enterprise Compliance API. Some remote sessions belong to an agent and have no owning user, for example Claude Tag sessions triggered by a mention in Slack. A per-person query cannot match them. To capture them, call `GET /v1/compliance/apps/sessions/remote` without `user_ids[]`, the filter that accepts 1–10 IDs from List organization users and excludes all agent-owned sessions.